`update` under `client.organization.plugins.installation_settings` sets one group's installation setting from Python when its first argument is an `rbac_group_` ID:

```python
client = anthropic.Anthropic()

setting = client.organization.plugins.installation_settings.update(
    "rbac_group_01F3xQqQzXyWvUtSrQpOnMlK",
    plugin_id="plugin_01Hq3vX8kZcN2mB7pR4tY9wL",
    installation_preference="available",
)
```

Send these writes one at a time for a given organization-owned plugin. The Claude Enterprise Plugins API handles simultaneous ones in sequence and can answer some with `503` and `x-should-retry: true` instead of applying them. Such a write is safe to repeat after a second or two.